**`project_doc` attachments in the Claude Compliance API**

`project_doc` is one of two attachment `type` values that List project attachments returns to Claude Enterprise organizations through the Compliance API. It denotes a plain-text document whose MIME type is always `text/plain` and whose ID starts with `claude_proj_doc_`. Get project document content retrieves the text. The type also covers documents that claude.ai converts to text when they are added to a project, for example a Word file.